An IT lead at an architecture firm gets the same ticket from five staff members: nobody can start a design, and nobody sees the prompt to bring old work over. Claude Design in Claude depends on artifacts. When artifacts are off for a Team or Enterprise organization, people can't create designs in Claude or move anything from the standalone version, and the "Claude Design lives here now" banner doesn't appear.

An owner checks Organization settings > Artifacts:

- **Artifacts:** on by default; everything below depends on it.
- **Design systems** (under Templates): moving and creating design systems; on for Team plans, off for Enterprise plans.
- **Design and Slides** (under Templates): creating new designs and slide decks; on by default.
- **Organization-wide sharing:** sharing moved work with everyone in the organization; on by default.